During a code freeze, Ingrid, an operations engineer, wants a typed migration command in Claude Code to stop with an explanation. Outside the freeze, it should run with a reminder about the current schema for Claude.

A `UserPromptExpansion` hook, which runs when a typed command expands into a prompt, can do both through three output fields. `decision` set to `"block"` prevents the command from expanding, and omitting it lets the command proceed. `reason` is the text shown to the user when the command is blocked. `additionalContext` is a string added to Claude's context alongside the expanded prompt, which is where the schema reminder belongs.

If Ingrid prefers a plain shell script without JSON for the freeze, she can write her explanation to stderr and exit with code 2. The block message then shows that stderr text to the user, just as it would show `reason`.